**Flagging a problem versus resolving it: Claude Code as a security reviewer**

Anthropic's guide "Scaling agentic coding across your organization" says organizations can use agentic coding tools themselves as security reviewers. Several of its recommendations for Claude Code go beyond a minimal review, as this comparison shows.

| Aspect | Minimal review | What the guide recommends |
|---|---|---|
| Depth | One type of check | Multi-layered analysis: static analysis for common vulnerabilities, architectural review for security patterns, and compliance checking against internal policies |
| Context | The same treatment for any stack | Detection tailored to the team's technology stack and security requirements |
| Output | The issue is identified | A specific, tested alternative is proposed |
| Purpose | A compliance checkpoint | A learning opportunity, with issues explained in developer-friendly terms |

Context matters, the guide notes, because a Node.js application has different security considerations than a Python Flask app or a Go microservice.

On output, the guide gives two illustrations. A report that a SQL query is vulnerable to injection should include the parameterized version of that query. A warning that cookie handling is insecure should be paired with "Use httpOnly and secure flags with SameSite=Strict configuration."

Claude Code can also track security debt, meaning outdated dependencies, deprecated security practices or missing security controls. The guide suggests using it to identify and catalog these items and to prioritize remediation.

None of this is meant to displace other tooling. Although Claude Code can help produce more secure code, Anthropic recommends using it alongside a team's existing security tools instead of as their replacement.